A product manager at a property-management startup is planning sprints for video walkthroughs in the company's iPhone app. The wish list has tenants entering calls, agents launching their own calls, and several extras, and she needs an order for the work.

The Meeting SDK iOS Guide in the Zoom plugin for Claude recommends building in stages. Step one is to achieve a stable join path with the default UI, meaning that users can reliably enter a meeting through the SDK's default interface. Step two, in the guide's words, is: "Add host-start and advanced features after baseline is stable."

For her plan, the first sprint covers tenants joining through the default UI and continues until that works dependably. Agents starting meetings as hosts, and the advanced features, are scheduled only once the join baseline holds.